A deployment of self-hosted Claude Managed Agents is made of one or more servers, their database, and your sandboxes. Your applications, the server, the database and your workers all sit inside your network. Applications call the server over the Managed Agents API, workers poll it for work, and the server writes its data to the database. Each model call goes from the server to the inference provider you configure, which is the Claude API by default.